At a design agency, a contractor uses a company laptop but sometimes switches the Claude Desktop app to his own personal account. The agency's administrator restricted which remote servers coding sessions may reach, and wonders whether the restriction follows the contractor after he switches.

It doesn't if the restriction lives only on the server side. When someone signs in to Claude Desktop with a personal account or with another organization, Desktop doesn't receive the agency's server-managed `sshHostAllowlist`, the list of hosts that SSH sessions in the Code tab may use. The administrator should keep the same list on the laptop too, in Claude Code's managed settings file or MDM policy, which Claude Desktop v3.1623.0 or later reads alongside server-managed settings. The policy lives in the `com.anthropic.claudecode` domain on macOS and at `HKLM\SOFTWARE\Policies\ClaudeCode` on Windows. Versions before v3.1623.0 need the key in server-managed settings too.